A fantasy football site is evaluating `claude-opus-5-6` for trade advice, using its existing OpenAI Python SDK client. The developer searches for a switch that makes the model deliberate before answering, then searches the response for the deliberation.

No switch is needed. Through Anthropic's OpenAI SDK compatibility layer, Claude 5 and later models and Claude Mythos Preview have thinking, the model's reasoning before its reply, on by default. The `thinking` field is left out:

```python
response = client.chat.completions.create(
    model="claude-opus-5-6",
    messages=[{"role": "user", "content": "Should I trade two bench receivers for a starting tight end?"}],
)
print(response.choices[0].message.content)
```

The second search comes up empty, because the layer's response doesn't include Claude's thinking. If the site wants to show a version of the reasoning, the native Claude API can return summarized thinking.